**Q: We pinned Claude API version `2023-06-01` so we could keep `temperature: 0` on Claude Opus 4.8. Still getting 400s. What's allowed?**

Pinning the older version doesn't restore free sampling on that model. On `2023-06-01`, Claude 4.7 and later models, as well as Claude Mythos Preview, accept one value per field at most:

- `temperature`: only 1
- `top_p`: only 0.99
- `top_k`: not accepted

Anything else returns a 400 error, including your `temperature` of 0. On Claude 4.7 and later models, `top_p` set to 1 fails as well, even though the field's description allows 0.99 or more. Sending `temperature` and `top_p` in the same request is also rejected, so the simplest fix is to drop the sampling fields.